A 150-page manual is over the line for a Claude request whose context window is smaller than 1M tokens, because such a request allows 100 pages. Otherwise the allowance is 600 pages. Everything in the payload is covered by that number. Being under it is no promise that the manual fits, since small fonts across many pages, heavy graphics, or complex tables can use up the context window first. These figures make up the per-request page limit of PDF support.